A shipping cooperative's data engineer plans to rebuild last spring's group-wide Claude spend whenever someone asks, without storing anything. Since spring, one member company has linked its Claude organization under the cooperative's parent organization and another has left.

The rebuilt figure won't reflect spring's membership. In the Usage and Cost Analytics API (beta), a report made with a parent-level `read:analytics` key covers whichever child organizations are linked at the moment of the request. The newcomer is counted, including its usage from before it joined. The departed company disappears completely, even for the months when it was a member. Any child with HIPAA readiness enabled is excluded as well, and nothing in the response indicates that.

To see who is contributing today, the engineer can add `group_by[]=organization_id`, which gives each child its own rows. A record of spring's lineup would have needed results saved at the time.